**Not copied to your storage** is a value that **Cases, transcripts** can show under **Data retention** when you select a workspace on the Claude Console's Workspaces page. For a workspace on Enterprise Frontier Safeguards (beta) with Claude Platform on AWS, you can fix it yourself. Go to that workspace's Data retention page, select your bucket under **Safety Case and Transcript storage**, and click **Save**.